A platform engineer keeps finding blog posts that disagree about which version of JSON Schema a Model Context Protocol (MCP) tool definition should follow, and she wants the document where the decision was made. That document is SEP-1613, "Establish JSON Schema 2020-12 as Default Dialect for MCP." Ola Hungerford created it on 2025-10-06 as a Standards Track proposal, and its status is Final. It made JSON Schema 2020-12 the default dialect, meaning the assumed version, for schemas embedded in MCP messages.

She should read it as history. A Final SEP preserves the design as it was accepted and does not reflect protocol changes made afterward. To learn what her server must do today, she checks the current MCP specification and its changelog, which hold the authoritative requirements.